Literature Integration Point 4 is one of the literature searches built into the Skill 9 Meta-Framework, the full workflow of the scientific-problem-selection skill in Anthropic's Bio-Research plugin. It belongs to the Parameter Strategy phase (Skill 4), where a researcher decides which project parameters are fixed and which float. It poses three questions: how successful projects handled parameters, what parameter choices led to breakthroughs, and what over-constraints caused failures.